`SDKChatMessageType` identifies the kind of chat message in the Zoom Meeting SDK. The Windows chat example in the Zoom plugin for Claude switches on three of its values for incoming messages: `SDKChatMessageType_To_All` means sent to everyone, `SDKChatMessageType_To_Individual` means a private message, and `SDKChatMessageType_To_WaitingRoomUsers` means sent to the waiting room.

```cpp
switch (msgType) {
    case SDKChatMessageType_To_All:
        std::cout << "  (sent to everyone)" << std::endl;
        break;
    case SDKChatMessageType_To_Individual:
        std::cout << "  (private message)" << std::endl;
        break;
    case SDKChatMessageType_To_WaitingRoomUsers:
        std::cout << "  (to waiting room)" << std::endl;
        break;
}
```